**Direct Claude API or going through AWS, Google Cloud, or Azure: how should I decide?**

Match the route to your priorities. The first-party Claude API suits a new integration, full feature access, and a direct relationship with Anthropic. It gives you direct access to the latest models and features, with billing and support from Anthropic.

A cloud platform API, reached through AWS, Google Cloud, or Microsoft Azure, suits existing cloud commitments, specific compliance requirements, or consolidated cloud billing. It integrates with the provider's billing and IAM (identity and access management). The caveat is that feature availability varies by platform, so confirm the availability and timing of each feature you depend on for the platform you're considering.